**brand.ai in Four Stages: From a Late Brand Book to a Plan to Replace It**

Anthropic's case study of brand.ai gives no calendar dates or Claude model version, but its account falls into a sequence.

**Stage 1: The earlier experience.** At her previous company, co-founder Chelsey Susin Kantor saw how slow agency-made guidelines could be. "We waited almost two years for our agency to create a brand book," she said of the set of guidelines meant to keep the brand consistent. In the meantime, teams spread over time zones had only a logo and a name to work from.

**Stage 2: Model evaluation.** Brand.ai compared multiple AI models for its brand management platform and selected Claude because it could understand and preserve authentic brand voice. Co-founder Michael Carter said the early tests showed thoughtful, nuanced communication, and he pointed to a "distinctly human quality" in the responses as the thing separating Claude from the other models.

**Stage 3: Results with enterprise clients.** With the Claude-powered platform in use, enterprise clients cut what they spent on brand compliance from $5M annually to a small fraction of that sum, according to the case study. Consistency improved alongside the saving.

**Stage 4: The stated goal.** Looking ahead, Kantor said, "We want to build something that makes traditional brand books obsolete," and described "A dynamic system where brands can grow and adapt while staying true to their core identity." Carter offered a broader prediction: AI tools will eliminate the brand bureaucracy and "meetings about meetings" that consume enterprise time, leaving teams free to build stronger brands. Both statements describe a future the company intends or expects.